An IT administrator at a logistics company wants engineers to open remote coding sessions only on approved build servers. She entered the approved hosts once in the admin console and assumes every laptop is now covered.

The setting for this is `sshHostAllowlist`, which limits the hosts that SSH sessions in Claude Desktop's Code tab can use. Claude Desktop v3.1623.0 or later reads it both from server-managed settings and from Claude Code's MDM policy or managed settings file on the computer. She should put the same list in both places, because users aren't always held to both lists. Three such cases are the period after each launch before Desktop has fetched server-managed settings, a user signing in to another organization or a personal account, and `managedSourcesBehavior` set to `"merge"` in the highest-ranked source. With an MDM policy, the key belongs in Claude Code's policy, not in Desktop's own device management policy.